A backend developer's company has one Slack workspace for engineering and another for operations, both belonging to the same Claude organization. In a channel shared between them, Claude answers him but doesn't use the repository or instructions his team set up, and a notice occasionally appears in the thread.

Claude Tag works this way in such channels. When the workspaces sharing a channel all belong to one Claude organization and an admin hasn't turned Claude off for these channels, Claude replies with only the organization's default access and settings. The repositories, instructions, and memory set up for that channel or its workspaces don't apply, and Claude posts a notice in the thread explaining this from time to time.

The guest check still applies first where guest access is restricted, so a shared channel that includes guest accounts may get no reply at all.